Game developer Felix runs Claude Code inside WSL2 on a Windows PC. He is about to open Unix sockets for sandboxed commands so a build helper can reach a local service, and he wants to know what else that change exposes.

On Linux and WSL2, the key that permits Unix sockets is `sandbox.network.allowAllUnixSockets`, which defaults to `false`:

```json
{
  "sandbox": {
    "network": {
      "allowAllUnixSockets": true
    }
  }
}
```

With `true`, commands can connect to every Unix socket, including the Docker socket, which can give control of the host. Two further effects matter to Felix. On both Linux and WSL2, sandboxed commands can also connect to VM sockets, the `AF_VSOCK` address family. On WSL2 specifically, the interop socket reopens, and that socket launches Windows binaries such as `cmd.exe` and `powershell.exe`.